People without a phone that receives text messages sometimes ask whether they can still sign up for Claude. A text-capable number is necessary, because a code has to reach that number by text before an account can be created and used. The step behind this requirement is phone verification, which applies to every new Claude user and cannot be bypassed.